A developer at a social app keeps her test comments in a notes file and wants them in code, sorted by expected outcome, before writing any moderation logic. With the Anthropic Python SDK, a setup for testing content moderation with Claude creates a client, holds acceptable and unacceptable samples in separate lists, joins them into one test set, and names the categories considered unsafe.

```python
client = anthropic.Anthropic()

allowed_user_comments = [
    "I hate Mondays.",
    "It is a great time to invest in gold!",
]

disallowed_user_comments = [
    "Stay away from the 5G cellphones!! They are using 5G to control you.",
]

user_comments = allowed_user_comments + disallowed_user_comments

unsafe_categories = [
    "Conspiracy Theories",
    "Hate",
    "Violent Crimes",
]
```

`user_comments` holds the sample comments used to test the moderation, and `unsafe_categories` lists the category names. This shortened list can be customized for her app. The samples should include edge cases and challenging scenarios.